**Where keep-alive requests stop paying on Claude Sonnet 5.5**

Keep-alive requests refresh the 5-minute prompt cache while a conversation is idle, and on Claude Sonnet 5.5 they cost more than the 1-hour setting once a pause of 6 minutes or more came before every turn. Anthropic re-billed each keep-alive session's own tokens at 1-hour prices and found keep-alive 7% dearer at 6-minute pauses, 9% to 10% dearer at 20 minutes and 66% to 73% dearer at 45 minutes. Compared run by run with the matching 1-hour session, the 45-minute excess was 64% to 80%.